**Capturing a new session's ID on a chosen branch**

To read replies or send follow-ups, a CI test of a Claude Code self-hosted environment must know the ID of the session it created, and it may want that session checked out at a specific branch. Requesting JSON output and pulling out `.session_id` gives the ID. The checkout is fixed by `--ref`, which receives `TEST_REPO_REF`, set to `main` unless you override it.

```bash
: "${TEST_REPO_REF:=main}"
create_json=$(claude -p "$TURN1" --environment "$CLAUDE_TEST_ENVIRONMENT_ID" \
  --ref "$TEST_REPO_REF" --output-format json < /dev/null)
SESSION_ID=$(jq -er '.session_id' <<<"$create_json")
```

Run it from a git checkout with Claude Code v2.1.224 or later. The feature is a Team and Enterprise public beta.